**When a tool search fails in the Claude Messages API**

A failed tool search returns no `tool_references` array. The Claude Messages API instead supplies an `error_code` set to `execution_time_exceeded`, `too_many_requests`, `unavailable`, or `invalid_tool_input`. Descriptive text may accompany the code in `error_message`, though that field can be null. The object holding these two fields sits in the `content` of the `tool_search_tool_result` block and has the type `tool_search_tool_result_error`.